**I want to see when each person came into a Zoom meeting and when they dropped off. I believe the participants report has join and leave times per person. Correct?**

Correct, going by the example response in the REST API Reports reference of the partner-built Zoom plugin for Claude (anthropics/knowledge-work-plugins). There the Meeting Participants Report returns a `participants` array whose entries have `id`, `name`, `user_email`, `join_time`, `leave_time` and `duration`:

```json
{
  "participants": [
    {
      "id": "user_id",
      "name": "User Name",
      "user_email": "user@example.com",
      "join_time": "2024-01-15T10:00:00Z",
      "leave_time": "2024-01-15T11:00:00Z",
      "duration": 3600
    }
  ]
}
```

All values shown are sample data. The report's endpoint is `GET /report/meetings/{meetingId}/participants`.